**Question: Aren't `expired` and `canceled` basically the same thing in Claude batch results? I was going to drop both.**

They are separate result types in the Message Batches API, and dropping both would lose work. When `result.result.type` is `"expired"`, the request should be resubmitted. When it is `"canceled"`, the result marks a request that was canceled. In TypeScript, give each its own branch:

```typescript
switch (result.result.type) {
  case "expired":
    console.log(`Resubmit ${result.custom_id}`);
    break;
  case "canceled":
    console.log(`${result.custom_id} was canceled`);
    break;
}
```

Use `result.custom_id` to find the original request for each expired item, then include those requests in a new `client.messages.batches.create` call. The other two result types are `"succeeded"` and `"errored"`.